Amara has just opened a tutoring business. She asks Claude to draft her first message to a prospective client, but she has not shared any of her own writing yet.

For this case, Anthropic's Small Business plugin has a rule in `voice-profile.md`, the shared file that holds the owner's writing voice. When no sample exists, Claude is told to say so plainly and to ask for three emails that the owner was happy with. The instruction is explicit: "Do not guess."

The file explains why. A guessed voice produces exactly the generic copy that the owner came to avoid, and the first draft is where trust in the skill is won or lost. Amara's part is to paste in three emails she liked. The file ranks such examples fourth among sources, below sent mail, logged CRM emails and notes, and website, newsletter or social posts.